Aaliyah, a nurse on a break at work, gets a request from Claude to confirm who she is. She has no wallet with her, so she considers the driver's license stored in her phone, her hospital badge, and a photo of her passport in her camera roll.

None of the three passes identity verification on Claude. Four categories are not acceptable:

- Photocopies, screenshots, scans, or photos of a photo
- Digital or mobile IDs, such as mobile driver's licenses
- Non-government IDs, including student IDs, employee badges, library cards, and bank cards
- Temporary paper IDs

Her phone license is a mobile ID, the badge was not issued by a government, and the passport picture is a copy. Aaliyah should wait until she has the original passport or physical license in hand, undamaged, legible, and not expired.